**How to structure a hiring analysis like the claude-cookbooks sample report**

The file `hiring_decision.md`, in the chief of staff agent folder of the Claude Agent SDK recipes in anthropics/claude-cookbooks, analyzes three senior engineering hires at a fictional company, TechStart Inc. Its figures are made up, but its order of work can be followed step by step.

1. **Lead with the answer.** Open with an executive summary that states the recommendation and includes a table comparing current and post-hiring metrics.
2. **Order the supporting analysis.** The sample numbers its parts as total cost, burn rate impact, runway, ROI (return on investment) and alternative options.
3. **Split costs into two kinds.** One-time items per hire are the recruiting fee, onboarding, and equipment and setup. Recurring items are base salary, benefits and taxes figured as a percentage of salary, and equity value.
4. **Build a first-year total.** Add the one-time costs to a single year of recurring costs. The sample arrives at $909,000.
5. **Estimate capacity gain.** The sample team grows from 25 to 28 engineers, a 12% increase. A productivity multiplier of 1.5x for senior versus junior engineers raises the effective increase to about 18%.
6. **Define revenue scenarios.** Scenario A is accelerated product development, Scenario B is technical debt reduction, and Scenario C is quality improvements that cut churn, from 2.5% to 2.0% in the sample.
7. **Compute payback periods.** Divide the first-year investment by each case's annual impact. The conservative case uses Scenario A alone, so $909,000 over $144K gives 6.3 years. The moderate case (A + C) comes to 3.2 years and the optimistic case to 2.0 years.